A volunteer at a local history society has scanned forty old newsletters. When he runs ordinary text extraction on them, nothing useful comes back, since each page is a picture of paper.

The fallback in Anthropic's PDF skill, found in skills/pdf/REFERENCE.md in the anthropics/skills repository, is OCR, optical character recognition, which reads characters out of images. Its function `extract_text_with_ocr` first turns the pages into images with `convert_from_path(pdf_path)` from pdf2image. It then runs `pytesseract.image_to_string(image)` on each image and appends the result to one string:

```python
# Fallback to OCR for scanned PDFs
import pytesseract
from pdf2image import convert_from_path

def extract_text_with_ocr(pdf_path):
    images = convert_from_path(pdf_path)
    text = ""
    for i, image in enumerate(images):
        text += pytesseract.image_to_string(image)
    return text
```

Called once per newsletter, the function returns the concatenated text of all that file's pages.